The 2024 Squarespace / Permira take-private, assembled from public SEC EDGAR filings into a real M&A data room, is the worked example for answering many analyst questions without reading the documents again each time. The corpus is processed once, in one dynamic workflow run with extractors, a resolver, analyzers and an organizer, and the result is a versioned memory store that serves as a wiki. Answers from it cost less per question and tag each fact with `[source | as-of]`. This Claude Managed Agents project is the `knowledge-wiki/` quickstart.